An enablement engineer at a furniture manufacturer is refreshing the onboarding slides for the company's Claude Enterprise administrators. Slides written in early October 2026 put a yellow "beta" badge on anything pre-release, and she is checking which badges to remove.

The badge on inference hooks comes off. Inference hooks left beta for Claude Enterprise organizations on October 20, 2026, so the slide can describe them as out of beta since that date. The announcement named Claude Enterprise organizations, and the slide should keep that scope.

Other items from the same weeks did launch as betas and need the badge as of their release: organization webhooks in the Admin API (October 20, 2026), the Claude Tag API (October 23, 2026) and the Usage and Cost Analytics API (October 29, 2026).